An apartment-maintenance ticket router uses the Claude API, and its developer has been testing pairings of Claude model and thinking depth to find the cheapest one that keeps quality. Several pairings remain untested, and he has no idea whether he is obliged to run them all.

He is doing the model×effort walk of an eval-driven cost-reduction search, where each pairing of model and effort level is a cell and the best cell so far is the incumbent. The walk stops itself when two conditions hold together. First, no unprobed cell projects under the incumbent's cost. Second, the extension trigger, the signal for extending the walk, is quiet. When both are true, the incumbent is the answer and the leftover cells stay untested. If either one is false, the stopping rule has not been met. Probing on after it is met, just "to be sure", is explicitly discouraged.